**`message_delta`: the event to read before using output**

`message_delta` is the streaming event where a Claude structured outputs response reports its stop reason, the value that says why the response ended. Structured outputs make Claude's response follow a schema, but a refusal or the token limit can end a response early. Code consuming the stream should read the stop reason from `message_delta` first and use the output only afterward.